An owner of a print shop sees a low and a high figure beside his expected net cash and wants to check the arithmetic himself. The cash-flow-snapshot skill in Anthropic's Small Business plugin sets that confidence band with this formula:

```
band_pct = weighted_avg_stddev_days / avg_payment_lag_days
low  = net_cash × (1 − band_pct)
high = net_cash × (1 + band_pct)
```

The band is the weighted average standard deviation of payment lag, in days, divided by the average payment lag. If his figures were 6 days and 30 days, the band would be ±20%, and a net of USD 10,000 would run from USD 8,000 to USD 12,000. The skill rounds band_pct to one decimal place and caps it at ±50%. Variance above that means the data is too thin to model, so it is flagged instead.